A site coordinator named Diego wants his scattered survey crews to send a short written update each day. He also expects mistakes: someone will enter the wrong location and need to fix it or take it down. He asks whether this whole cycle can be handled from Claude.

The Geekbot integration for Claude has tools for it. Geekbot is an assistant for Slack and Microsoft Teams, and a standup is the regular update Diego has in mind. Three tools listed in the Claude marketplace concern standups: `create_standup`, `list_standups` and `get_standup_participation`. Four concern reports: `post_report`, `list_reports`, `edit_report` and `delete_report`.

Going by the names, Diego's setup step corresponds to `create_standup`, the daily submissions to `post_report`, and corrections to `edit_report` or `delete_report`. Using Geekbot with Claude requires a Geekbot paid plan.